Priya builds a React storefront at her desk and wants to check on Claude's progress from her phone during the train ride home. She has been hunting through menus for the place that decides which sessions reach her phone.

That feature is Remote Control in the Claude Desktop app's Code tab. Once Remote Control connects a local or SSH session, the session appears at claude.ai/code and in the Claude apps on devices signed in to her claude.ai account. To set which sessions connect and whether other devices can start one, she opens **Settings > Code** or **Settings > Claude Code** and picks a choice in the **Use Remote Control from your phone and other devices** dropdown. If she sees a **Connect new sessions to Remote Control** switch instead, she turns it on or off to set whether new sessions connect.